Before any comment from Claude reaches a GitHub pull request, several agents work in parallel on the diff and the code around it, which is the Find stage. Their candidate findings are tested against the code so that false positives drop out (Verify). What survives is deduplicated and ordered by severity (Rank), and the results are then published on the pull request (Post). These four stages make up one review in Code Review, a Team and Enterprise feature whose reviews run on Anthropic infrastructure.